**Q: I'm new to Zoom Whiteboard's API. I want to see a list of whiteboard sessions, look at what happened in them, and download the activity file. What do I request?**

Those are the Whiteboard archiving endpoints, and each has its own granular OAuth scope, a permission string tied to a Zoom API endpoint. According to the granular scopes reference in the Zoom plugin from Anthropic's knowledge-work-plugins repository:

- List whiteboard sessions: `whiteboard:read:list_sessions`
- List session activities: `whiteboard:read:session`
- Download an activity file: `whiteboard:read:archived_file`

All three use the `read` action, and each is also listed with an `:admin` suffix, giving `whiteboard:read:list_sessions:admin`, `whiteboard:read:session:admin` and `whiteboard:read:archived_file:admin`.